**`fallbackModel` in Claude Code settings**

`fallbackModel` is a Claude Code settings key whose value is an ordered chain, and the position of each entry in that chain carries meaning. For that reason Claude Code does not merge it across settings files the way it merges ordinary lists such as `permissions.allow`. It finds the highest-precedence file that defines `fallbackModel` and uses that file's entire value.